**Q: I've used PHP's built-in query string helpers for years. What's the objection to them in the Anthropic SDK for PHP?**

They alter the query string. As REVIEW.md in anthropics/anthropic-sdk-php explains, `parse_str()` renames keys such as `page.token`, and both `parse_str()` and `http_build_query()` change how arrays and values are encoded. A query string that goes through them may not come out as it went in.

For that reason, REVIEW.md tells reviewers to report as Important a new `parse_str()` or `http_build_query()` call on a query string the SDK passes on. The rule has two conditions: the use is new, and the string is one the SDK passes on.